Docker is the basis of the reference implementation for Claude's computer use tool, the client-side tool for operating a desktop with screenshots, mouse actions and keyboard input. A developer trying computer use for the first time can begin from this complete implementation. To find it, open the `anthropics/claude-quickstarts` repository on GitHub and look on the `main` branch for the directory named `computer-use-demo`.